**Q: I return `{"continue": false}` from my `TaskCreated` hook to halt Claude when it creates a task I don't want, but it just carries on. Is my JSON broken?**

The JSON isn't the problem. Claude Code ignores `continue: false` when it comes from a `TaskCreated` hook, the event that runs while a task is being created via the `TaskCreate` tool, and Claude keeps working.

What this event can do is block the task itself. Exit with code 2 and write your message to stderr, or return `{"decision": "block", "reason": "..."}`. With either one, Claude Code deletes the task and returns your message to Claude as the tool's error.